# Code Review: A First Draft of an `ant apply` Workflow

A pull request adds these GitHub Actions steps, triggered on every push to `main`, to sync Claude API resources with the `ant` CLI (version 1.30.0 or later):

```yaml
steps:
  - uses: actions/checkout@v5
  - run: ant apply --yes
  - run: |
      git commit -am "Update lockfile"
      git push
```

**Name the directory.** A bare `ant apply --yes` handles only files already tracked in `claude-lock.json`, the lockfile of resource IDs. An agent file added in the merge would be skipped. Write `ant apply --yes .`.

**Serialize the runs.** The CLI blocks a second apply only if the same user starts both on the same machine with the same lockfile, so CI cannot rely on that guard. Add `concurrency: ant-apply` to the job, and check out with `ref: main` so a queued run sees the lockfile commit from the run before it.

**Commit after failures too.** A partial apply still records what it created. The commit step needs `if: always()`.

**Prevent self-triggering.** Add `paths-ignore: [claude-lock.json]` under the `push` trigger so the lockfile commit does not start the workflow again.

**Harden the Git commands.** Exit early when the lockfile is unchanged, and rebase before pushing, because `main` can advance during the apply and a plain push would then be rejected.

```yaml
- name: Commit the lockfile
  if: always()
  run: |
    git diff --quiet claude-lock.json && exit 0
    git config user.name "github-actions[bot]"
    git config user.email "github-actions[bot]@users.noreply.github.com"
    git commit -am "Update claude-lock.json [skip ci]"
    git pull --rebase
    git push
```